`anthropic-version`, `anthropic-beta` and `anthropic-workspace-id` are the three headers defined as optional for the Claude API's beta endpoint `POST /v1/vaults/{vault_id}/credentials/{credential_id}/mcp_oauth_validate`, which tests a vault's MCP OAuth credential against its MCP server. `anthropic-version` and `anthropic-workspace-id` each take a string, while `anthropic-beta` is an array of beta names (type `AnthropicBeta`). Example calls to this endpoint send `anthropic-version: 2026-10-21` and `anthropic-beta: managed-agents-2026-04-01`.